**Questions from a TypeScript team that serves Claude through Microsoft Foundry**

*We want to attribute requests to our customers. Can we create user profiles on Foundry?*
No. A user profile is the record that identifies one end customer by a `uprof_` ID, and it comes from the `/v1/user_profiles` endpoints. Microsoft Foundry doesn't offer them, and neither do Amazon Bedrock and Vertex AI. Create the profiles in a Claude API organization.

*A sister team creates its profiles in an organization on Claude Platform on AWS. Can we share that approach?*
That option serves requests sent through Bedrock or Vertex AI. Profiles for Foundry traffic are created in a Claude API organization.

*Which method registers a customer?*
In the TypeScript SDK it is `client.userProfiles.create`, and the Python SDK spells it `client.user_profiles.create`. On the Claude API the call takes a Developer API key or a token with the `workspace:developer` scope, from a person or service account with the developer role or higher. It does not take an Admin API key.

*What do we keep from the response?*
Keep the `id` of the returned profile. It is the user profile ID that travels with all of that customer's requests, in the `anthropic-user-profile-id` header. Save it on your customer record, since creation isn't idempotent.

*Can we start sending IDs as soon as the profiles exist?*
One step comes first. The organization that holds your Foundry resource has to be linked to the Claude API organization in which you created the profiles.

*Does attribution cover all of our Foundry deployments?*
It applies only to deployments hosted on Anthropic, so check how each deployment is hosted before you add the ID to its requests.

*What happens to requests that we leave untagged?*
They aren't attributed to any customer.